**I'm new to this and just want Claude to list my Zoom whiteboards and open one through MCP. I assume a user OAuth token is the safe bet for that. Am I right?**

Yes. The `zoom-mcp/whiteboard` skill in the partner-built Zoom plugin (anthropics/knowledge-work-plugins) names user OAuth with Whiteboard scopes as the verified working path for the two Zoom Whiteboard MCP tools you need. Those tools are `list_whiteboards`, which discovers the whiteboards you can access, and `get_a_whiteboard`, which you call with a specific `whiteboard_id`. The scope condition is part of that claim: the verified path is a user OAuth token carrying Whiteboard scopes. The skill lists the read scopes as `whiteboard:read:list_whiteboards` and `whiteboard:read:whiteboard`.